Hannah builds an IDE plugin that connects to many different HTTP-based MCP servers. Some say which permission they want when they reject the first request, some only publish a list, and some do neither. She needs one rule for the first login.

The scope selection strategy in MCP authorization (specification version 2026-07-28) supplies it. During the initial authorization handshake, an MCP client SHOULD choose scopes in this priority order:

1. Use the `scope` parameter from the initial `WWW-Authenticate` header in the 401 response, if the server provided one.
2. If `scope` is not available, use all scopes in `scopes_supported` from the Protected Resource Metadata document. If `scopes_supported` is undefined, omit the `scope` parameter.

For a server that gives neither hint, her plugin therefore sends its authorization request without a `scope` parameter.